A travel-booking company imported its itinerary agent and vault credentials into Terraform. In the generated file, the developer sees `null` wherever she expected a server address, although the addresses had been set long ago.

The Anthropic Terraform provider treats these URLs as sensitive, so the configuration from `terraform plan -generate-config-out=generated.tf` leaves them `null`. She has to type them into `generated.tf` herself, in these places:

* each agent's `mcp_servers`
* `mcp_server_url` on vault credentials
* `token_endpoint` on vault credentials

For the itinerary agent, that means filling in the URLs of its MCP servers and then working through each imported credential. When the addresses are in place, `terraform plan` checks the result and `terraform apply` finishes the import.